A senior administrator at a manufacturer doubts that the Claude Office add-in's chat history really sits on each user's machine, and she is reluctant to run a script just to find out.

She does not need to run one. The folder is plain and readable without running anything, and the claude-for-msft-365-install plugin's export guide suggests pointing a skeptical admin straight at it. On Windows, she pastes this into File Explorer:

```
%LOCALAPPDATA%\Microsoft\Office\16.0\Wef\webview2
```

On macOS, each Office app has its own container; Excel's is:

```
~/Library/Containers/com.microsoft.Excel/Data/Library/WebKit/WebsiteData/Default
```

Both export scripts also print these paths in their help output: `--help` for `export-addin-data.sh` on macOS, and `Get-Help` for `export-addin-data.ps1` on Windows.